Once a Claude Cowork scheduled task goes from the computer to the cloud, its permission mode doesn't hold back file work: runs may read files in the task's folders, change them, and run commands on them with no approval. Deleting files there is the exception and requires a person to approve. Using a folder also means the task keeps depending on the computer. The move happens either automatically, done by Claude Desktop while it is open, or when the person opens the task's menu and selects **Move to cloud**.